**Our Rust service may run on a platform where server-side `fallbacks` isn't offered. Will the Anthropic SDK still reroute refused requests for us?**

It won't. The beta Rust SDK for the Claude API includes no refusal fallback middleware, meaning no client-side layer that resends a refused request to another model. Where server-side `fallbacks` exists, that is the mechanism to use from Rust. Where the platform doesn't provide it, the retry is your application's job: detect the refusal and send the request again on the fallback model.

A refusal shows up in the message's stop reason:

```rust
use anthropic::types::messages::StopReason;

match message.stop_reason {
    Some(StopReason::Refusal) => {
        // resend the request on your fallback model here
    }
    _ => println!("{}", message.text()),
}
```